The Claude Code self-hosted runner, the process that executes cloud sessions on your organization's host, clones a repository by its `https://` URL. The repository for a first test session therefore has to be either public or one that the host can already clone over HTTPS without being prompted for credentials. Having only an SSH key on the host isn't enough. To clone over SSH instead, you need to rewrite git URLs. Self-hosted environments are in public beta on Team and Enterprise plans.